Every time a customer of a subtitle translation service clicks the button to pay for Claude through their own organization, the back end logs `invalid_scope` and the approval never starts.

The service uses Linked billing, which is in beta on the Claude API. `auth.claude.com` returns `invalid_scope` for a pushed authorization request in two situations worth telling apart:

* **The app lacks the scope.** For example, the request asks for `offline_access` while **Offline access** is off on the OAuth app's **Permissions** tab in the Claude Console. Turn the permission on or drop the scope from the request.
* **The scopes changed minutes ago.** A saved change takes a few minutes to reach `auth.claude.com`, and a request sent before then is refused. Waiting and sending the request again resolves it.

The developer should compare the requested scopes with the **Permissions** tab, then check when the tab was last changed.